Zero data retention (ZDR) eligibility for citations is a conditional status, even though the feature itself runs on every Claude model. Citations return the exact passages from supplied documents that support Claude's claims. Model availability has no exception, but the ZDR status reads "Eligible (restrictions apply to Covered Models)". These are two separate statements, and the first does not cancel the condition in the second.